On a train with patchy signal, Samir starts Claude Code with his company's Team account and asks Claude to read a library's online documentation. Claude has no way to fetch the page, although the same request worked at the office the day before.

One explanation is a change from Claude Code 2.1.285, released September 29, 2026. If the organization policy couldn't be loaded at startup, WebFetch, the tool for fetching web content, is withheld until that policy loads. The change covered Team sessions, Enterprise sessions, and sessions whose sign-in plan Claude Code can't determine.

If Samir's weak connection kept the policy from loading at launch, WebFetch stays withheld only until the policy loads. He can carry on with work on local files in the meantime and ask for the web page again afterward.